**Create External Key (Claude API)**

Create External Key is the Claude API operation that makes a new external key config. The config it produces is owned by the organization of the caller who sent the request. The operation uses the POST method on the base path of the External Keys endpoints, with no ID in the path:

```
POST /v1/organizations/external_keys
```